On Monday, a platform lead named Aisha added commands that check tool calls to her company's central configuration. On Tuesday, one data engineer reported that Claude Code refused to open in his terminal.

The cause lies in how Claude Code treats `hooks` in the JSON on the Enterprise Admin Console's **Claude Code** page. If the JSON sets `hooks` and a computer doesn't accept the organization's commands, Claude Code doesn't use the organization's connection at the next start. It then doesn't start unless the developer or the computer sets a provider. Its message gives the same cause as `/status`: Claude Code `runs commands only from the organization whose commands ran here first`.

Aisha can name her organization in `forceLoginOrgUUID` in that computer's managed settings, which makes it accept the commands. The `hooks` setting requires Claude Code 2.1.336 or later.